Someone who wants to teach Claude how to handle a specific task or workflow can write a set of instructions and package them as a simple folder. Anthropic calls that package a skill. The term is defined this way in the introduction to the company's "Complete Guide to Building Skills for Claude," which goes on to cover planning, structure, testing and distribution.